**What is Code in Claude Desktop?**

*I'm a developer at an agency on Claude for Government. People mention "Code" in Claude Desktop. What's it for and how do I open it?*

Code is the part of Claude Desktop meant for software development, and it works directly in the folder you open. If you have it, select its icon at the top of the sidebar.

It isn't there for every user. You get Code only if your organization gives it to you, so a colleague's app may show it while yours does not. If you need it for software work and can't find it, ask your organization's owner.